An interactive fiction game on the Claude API rewrites its system prompt whenever the player enters a new location, then resends the whole history. On a model with preserved thinking, a request fails with:

```
The block is bound to a different conversation
```

This error arises on models with preserved thinking when a thinking block, which holds Claude's reasoning from an earlier turn, is sent back after something before it changed. Three kinds of change trigger it: the system prompt, the tools, or a message that precedes the block. The game's rewritten prompt is the first kind.

To continue the current playthrough, drop the invalid thinking blocks from the request. To prevent the error, append updates instead of editing what was already sent. The game should add each new location to the end of the conversation and leave the original system prompt as it was.